**My parser treats the response from `GET /v1/deployment_runs` as a bare list of runs. Is that right?**

It isn't a bare list. A successful (200) response from List Deployment Runs, a beta Managed Agents endpoint on the Claude API, is a JSON object with two keys. `data` is the array of deployment run objects, and `next_page` is an opaque pagination cursor. In outline, with the runs omitted:

```json
{
  "data": [],
  "next_page": "next_page"
}
```

Iterate over `data` to read the runs. To fetch more, pass the `next_page` value back as the `page` query parameter on the following request; `next_page` is null when there are no more results. An invalid or expired cursor returns a 400.